Drafting workplace policies with state supplements calls for attention to jurisdiction, and Anthropic describes one Claude legal plugin as jurisdiction-aware. Lawyers can use it to review hiring and termination decisions, classify workers, keep track of leave deadlines, and run investigations, in addition to the policy drafting. In Anthropic's guide to Claude for the legal industry, the plugin that covers these tasks is called Employment Legal.